**Briefing: missing events, repeated pages and unavailable live data in Zoom Contact Center**

*The document.* "Forum-Derived Top Questions (Contact Center)" is a reference file in the partner-built Zoom plugin for Claude, which lives in Anthropic's knowledge-work-plugins GitHub repository. It gathers the most common recent Developer Forum asks about Zoom Contact Center integrations into a checklist and supplies an answer pattern for each group. Three of those groups concern data that does not arrive as a developer expects.

*Events that seem absent.* Developers ask why `contact_center.user_status_changed` or engagement events appear to be missing, and why a documented event name does not fire as expected in a given lifecycle. The checklist advises attaching listeners before the channel or session begins. Event coverage should be verified for the particular channel and engagement phase in question. It also recommends confirming that webhook deliveries are not being blocked by network or security layers.

*Pages that repeat.* In historical analytics endpoints, the paging value `next_page_token` can loop over the same records. The advice is to leave all filter parameters unchanged while paging, to pass the token exactly as returned, and to avoid mutating sort or filter inputs partway through. Client code should detect duplicate pages and include stop conditions.

*Data that is not offered live.* Some asks concern access to in-progress chat messages or other internals of a live interaction. The checklist separates near-real-time events from post-engagement reporting APIs. Where an in-progress data surface is unavailable, it advises saying so early, and it directs workflow design toward the lifecycle events that are available and toward finalized engagement data.